Google Ads Optimizer, the Claude marketplace plugin by Automations.app, includes 10 skills, and its listing describes them as instruction-only. The marketplace files it under two categories, Marketing and APIs. Among the included skills are `google-ads-audit`, `google-ads-action-plan`, `google-ads-budget-bidding`, `google-ads-conversion-qa`, `google-ads-creative-landing-pages` and `google-ads-experiments`.